Zero risk is not the goal for a CISO (chief information security officer) in the age of agentic AI, in one security leader's view. The job is to make agentic risk "legible and bounded," which lets leaders deliberately accept the risk they can manage so that "the business moves on our terms instead of around us." The view belongs to Anthropic's Deputy CISO, Jason Clinton, and it opens the first chapter of "The enterprise guide to securing coding agents."